The `WorktreeRemove` hook, which Claude Desktop 19.28495.1 or later runs on the host when a user deletes an SSH remote session working in a hook-created folder, is turned off by the same settings as the `WorktreeCreate` hook. For every host, add `EnterWorktree` to `disabledBuiltinTools` in Claude Desktop's configuration. For one host, set `disableAllHooks` in that host's Claude Code managed settings, following "Add a key to Claude Code managed settings", because new managed settings can replace Claude Desktop's policy, including the sandbox.